Ingrid, a database administrator, has drafted instructions for her Claude Code plugin's autonomous helper. They begin with "I am..." and run on as one unstructured paragraph. She wants a better voice and layout.

Those instructions are the agent's system prompt, which is the Markdown body of the agent file. The agent-development skill in Anthropic's plugin-dev toolkit (repository anthropics/claude-plugins-official) says to write it in the second person, addressing the agent directly. Its standard template opens with a role sentence, followed by five sections, shortened here:

```markdown
You are [role] specializing in [domain].

**Your Core Responsibilities:**
1. [Primary responsibility]

**Analysis Process:**
1. [Step one]

**Quality Standards:**
- [Standard 1]

**Output Format:**
Provide results in this format:
- [What to include]

**Edge Cases:**
Handle these situations:
- [Edge case 1]: [How to handle]
```

Ingrid changes her opening to "You are..." and sorts her paragraph under those five headings.